**anthropic_rbac_roles: if I leave `max_items` out, I get everything, right?**

Right. In the Anthropic Terraform provider, `max_items` is the only optional argument of the `anthropic_rbac_roles` data source, which lists RBAC Roles. It is a Number that sets the maximum number of items to fetch. When it is unset, all items are fetched, and setting it to 0 has the same effect rather than returning an empty list. To cap the result, give it a positive number:

```hcl
data "anthropic_rbac_roles" "some" {
  max_items = 10
}
```

This block fetches at most 10 roles into the read-only `items` list.